**The "stopped while the respawn was in flight" message in Claude Code**

`Session <id> was stopped while the respawn was in flight` could appear in Claude Code releases before v2.1.246 when someone pressed `Enter` too early on a freshly dispatched background session. The session's worker process had not finished starting, and the attempt to open it could stop the session. Version 2.1.246 addressed this in agent view, the research-preview session list started with `claude agents`: Claude Code held the open request until the worker process was up, then attached the terminal to the full conversation.